Amara leads product at a small company that makes security software for defenders. Her director asks her to find out whether there is a program for cyber work with Claude that is taking applications, and whether any condition comes with it.

The Claude changelog names one: the Cyber Verification Program, abbreviated CVP. It is accepting constrained product applications for Defense Access. The opening is specific in two ways, since the applications being accepted are constrained product applications and the access they are for is Defense Access. A condition is attached as well: data retention is required. Amara's note to her director therefore has two lines. The first says that the CVP is accepting constrained product applications for Defense Access, and the second says that data retention is a requirement and should be weighed before the company applies.